**Wiping a Bundle's read-only repositories**

To leave a Claude Tag Bundle with no listed read-only repositories, send this body through the Claude Tag API (beta, Claude Enterprise organizations only):

```json
{"read_only_repositories": []}
```

Go code passes `[]string{}`, Java code passes `List.of()`, and the CLI uses `--read-only-repository '[]'`, or `--repository '[]'` for write access. `null` clears a list too, but the empty list is the recommended value. Some access remains afterward: grants from other Bundles, content that running sessions copied, and access the lists leave out. The request is Update Bundle Repositories.